**Q: My understanding is that in the email-agent demo (anthropics/claude-agent-sdk-demos) the agent's parameters go straight into the action handler, so a missing field only surfaces once the handler blows up. Right?**

No. The demo's v2 actions design checks parameters before execution. Each action template, the TypeScript file behind a one-click chat button, declares a JSON schema called `parameterSchema` in its `config`. All parameters are validated against that schema first:

```typescript
const validation = validateParams(params, template.config.parameterSchema);
if (!validation.valid) {
  return {
    success: false,
    message: `Invalid parameters: ${validation.errors.join(", ")}`
  };
}
```

If validation fails, the function returns early with `success: false` and a message joining the validation errors with commas. A template whose schema lists `recipient` as required would therefore reject a call without it before the handler runs.